**Q: I always figured tracing stops at my app's edge and whatever the Claude API does is a black box. Still the case?**

It isn't. With API tracing, the Claude API sends OpenTelemetry spans to your observability platform for each model request and tool use that it runs. Those spans originate on the API's side, not in your process.

API tracing is one of two span sources in Claude Platform's OpenTelemetry support. The second is SDK tracing, where the Anthropic SDK emits spans in your application. With spans from both the SDK and the API, OpenTelemetry traces your Messages API requests, tool uses and Managed Agents sessions.